**Retention period for Claude Tag sessions** is Claude Tag's own retention setting. It appears in the **Data retention** section of **Organization settings > Data and privacy** and requires the Enterprise plan. The setting is separate from the other retention periods in that section, and its reach is limited: it can delete only Claude Tag sessions and the sessions that those sessions start.